# Claude Science: what it is and what it runs

Claude Science lets Claude do scientific computing by writing code and executing it. It was once a standalone desktop app. That app has closed, and Claude Science is now something you turn on in Claude. People who used the earlier app can add their work to Claude at https://claude.ai/move-claude-science.

Claude writes and runs three kinds of code in Claude Science: Python code, R code, and shell commands. The default place for that code to execute is Anthropic's cloud. The alternative is your own compute, which means your computer, or a server, lab machine, or cluster that you connect.

The cloud environment arrives with common scientific packages ready to use, among them NumPy, pandas, SciPy, and Matplotlib. When you are unsure whether a particular package is present, ask Claude in a chat. Two things in the cloud depend on a setting: using R, and installing packages beyond the ones already there. The setting is **Use the internet while making files**, and some accounts label it **Allow network egress**. On Team and Enterprise plans, an Owner controls it, so a member who needs R in the cloud has to ask an Owner if the setting is off.

Consider a researcher who wants to fit a curve with SciPy and plot it with Matplotlib. Both packages are ready in the cloud, so no install is needed. If the same researcher later wants to repeat the fit in R, the internet setting has to be on first.

One kind of conversation is excluded altogether: Claude Science doesn't work in Incognito chats.